# Decision guide: fix it, leave it, or clean up after it

Some alarming signs in the self-hosted sandbox demos of anthropics/claude-quickstarts call for action and some do not. These demos run each Managed Agents session in a short-lived sandbox that a host poller starts. The demos' runbook supports the following decisions.

**Does the container log show `tool 'repl' not owned by this runner`?** Look at what happens next. If the session sits in `running` and nothing else happens, fix the agent, because it isn't pinned to the toolset:

```yaml
tools: [{type: agent_toolset_20260401}]
```

The agent files in `agents/` carry this pin, while an agent made by hand may lack it. If a pinned agent logs the odd `repl` line and carries on, leave it alone.

**Does the `docker-memory/` container log `failed to download skill`?** Leave it. The skills API takes the environment key, which is the credential the host poller uses, and this variant never places that key in a container. The line is expected.

**Does attaching a memory store with `ant beta:sessions create --resource` return a 400 reading `resources are not supported with self-hosted environments`?** No local change will help. The organization doesn't yet have memory on self-hosted environments enabled.

**Is the disk filling with Docker volumes named `shs-ws-*` or `shs-mem-ws-*`?** Clean up by hand. These are the per-session `/workspace` volumes, and nothing removes them automatically. Identify the ones that belong to dead sessions and delete those with `docker volume rm`.